Routing workflows, which categorize requests and send them to specialized prompts, exist because one generic prompt cannot handle very different request types effectively. Take a social media marketing tool built on the Claude API that writes video scripts from a topic the user enters. The topic "programming" calls for educational content with clear explanations and definitions. The topic "surfing" works better as an entertainment script that emphasizes excitement and visual appeal.